Deciding an auto insurance claim involves fact gathering followed by one judgment, and the two can run on different Claude models. Loss details, policy and exclusions, claim history, the fraud record and the payout are collected by five Haiku 4.5 subagents. One Sonnet call makes the recommendation by checking what they found against a rule card, a condensed version of the underwriting manual. This Claude API design is the task decomposition example in the Claude Cookbook cost optimization guide, published August 9, 2026.